**`actor` across the three platforms**

`actor` records the sender of a flagged message in a Safety Cases API (beta) read, and its type depends on the platform:

| Platform | `actor` type |
| --- | --- |
| Claude Platform | `user_actor`, `api_actor`, or `service_account_actor` |
| Claude Platform on AWS | `federated_actor` |
| Claude Models on Google Cloud (Anthropic managed) | `federated_actor` |

Anthropic records no more than one sender per message. With none recorded, the field is `null`. Anthropic can add other types.